**Q: After upgrading the Anthropic Python SDK, my type checker says `BetaSkill` isn't the container skill reference anymore. Which names map to which?**

Version 1.2.0 (2026-08-27) reassigned that name:

- The Beta Messages container skill reference (`skill_id`, `type`, `version`) was renamed from `BetaSkill` to `BetaContainerSkill`.
- The request-side `BetaSkillParams` kept its name.
- `BetaSkill` became the Skill object returned by `client.beta.skills.create()`, `retrieve()` and `list()`, replacing `SkillCreateResponse`, `SkillRetrieveResponse` and `SkillListResponse`.
- Skill versions became `BetaSkillVersion` and `BetaDeletedSkillVersion`, replacing the `Version*Response` types.

Because `BetaSkill` still exists with a different meaning, check each old use and switch the container references to `BetaContainerSkill`.